**Open source options for receiving Claude traces?**

Two of Anthropic's OpenTelemetry tracing partners are described in open source terms. Langfuse is an open-source platform for agent observability and evaluation. Elastic offers observability built on open source. Both can receive the traces that the Claude API and the Anthropic SDK produce for Messages API requests, tool uses and Managed Agents sessions. Langfuse's description speaks to agents and evaluation specifically, while Elastic's is about observability in general, so let that guide which you examine first. If you prefer a different open source tool, the requirement is that it accepts the OpenTelemetry Protocol (OTLP), whether or not it's a named partner.